The naming convention at a bookkeeping-software firm prefixes every resource with its cloud, so the draft for a new Claude safety-data bucket reads `google_Ledger_Archive`, placed in a dual-region.

Neither choice works for customer-owned storage in Enterprise Frontier Safeguards (beta), where the Admin API registers a Google Cloud bucket as an External Storage, Anthropic's record of it. The `bucket_name` must be 3 to 63 characters of lowercase letters, digits and hyphens, with a letter or digit at each end. It can't begin with `goog` or contain `google`. The draft fails on its capitals, its underscores and its prefix, while `ledger-archive` fits the rules. The name must also be new, because the Terraform file creates the bucket.

For `region`, pick one supported single region, such as `us-east5`. Dual-regions and multi-regions are excluded. **Connect storage** in the Claude Console lists the supported ones.